**Worked example: matching a redesign request to the Mobbin plugin**

A designer has a screen in an app and wants an AI agent to redesign it. She sets three requirements: the new version should follow what working apps actually do, it should match her team's design system, and she wants to know the basis for each edit. She checks these against Mobbin, a plugin whose Claude marketplace page is claude.com/marketplace/plugins/mobbin.

Her first requirement is grounding in real products. Mobbin's listing says the plugin includes a skill that redesigns a screen "from patterns real apps ship." The same listing puts the material available to the agent at 600,000+ real app screens, together with the skills to use them.

Next she looks at visual fit. The skill is described as producing the redesign "in your own design system," which in her case is the one her team already uses.

Her last requirement is traceability. The listing states that the redesign comes "with the references behind every change," so each modification should arrive with the references it drew on.

All three requirements correspond to claims that Mobbin makes in its listing. She also notes that the redesign skill is one of two named parts of the plugin: alongside it, the package includes a component called the Mobbin MCP.